An automation engineer wants a quick pass-or-fail signal for generated workbooks and plans to treat a script that finishes without complaint as a pass. With `recalc.py`, the recalculation script in Anthropic's xlsx skill (anthropics/skills repository), that plan would let broken files through. The script normally returns JSON with a `status` of `success` or `errors_found`, and `errors_found` exits 0. The only case that exits non-zero is JSON with an `error` key instead of a `status`, which means nothing was recalculated at all. The exit code therefore separates "recalculated" from "not recalculated" and says nothing about formula errors. The skill's warning is to "never treat a clean exit as a clean workbook." The engineer has to read `status` and `total_errors` in the JSON.